When an ID token from `auth.claude.com` contains a random value that the app itself supplied in the authorization request, the app is expected to check that value. This round trip is optional in the beta feature signing in with Claude: it is recommended, and a request can omit it. An app that opts in generates a random value of no more than 512 characters and sends it in the parameter called `nonce`.